Every Monday, Beatriz wants a report on which of last week's TODO comments in her team's mobile app are still open. She would rather not depend on saved agent state surviving on the build machine for seven days.

For this scheduled Claude Agent SDK job, the fit is a fresh session with the prior findings fed in. The pattern suits any job that needs only what the last run reported. Beatriz keeps last week's reply and supplies its findings to a new session.

Three properties make it work for a TODO-debt tracker. The finding ids in the reply carry everything the comparison needs. Each cycle judges the code fresh. No saved session can go stale or missing between cycles. If her job instead had to compare against everything the last pass read, including material that never entered the reply, a resumed session would be the right choice.